**What happens to a parallel session's files on exit in Claude Code**

After a parallel Claude Code session ends, its separate file tree doesn't always need manual cleanup. If that tree is clean at exit, it gets removed on its own. Sessions you have named behave differently, because Claude checks with you before the removal. This exit behavior applies to worktrees, the per-session file trees that keep multiple agents on one codebase from clobbering each other's changes.